To set up a solo lawyer's practice profile, Claude needs to learn how the office runs and who the lawyer usually deals with. That means finding out how limitations deadlines are tracked, which case management software is used, where documents are stored, which courts and opposing parties or counsel recur, who serves as co-counsel or sends referrals, and how conflicts get cleared. A question whose answer is already obvious from earlier in the conversation is skipped. In Anthropic's claude-for-legal litigation-legal plugin, these questions form Section S3 (Office management and landscape) of the solo path in `/cold-start-interview`.